**Q: Checking my reading of the compliance-check skill in Anthropic's Legal Productivity Plugin: GDPR and UK GDPR share the same response deadlines for data subject requests, correct?**

A: Correct. According to the compliance-check skill's response timeline table, both the GDPR (the General Data Protection Regulation, covering individuals in the EU/EEA) and the UK GDPR call for a substantive response to a data subject request within 30 days. Each can be extended by 60 days, provided notice is given. The skill says neither regulation specifies a deadline for an initial acknowledgment, though it lists acknowledging promptly as best practice. It also cautions that regulatory requirements change frequently and should be verified with authoritative sources.